# Reference card: how a stream ends, and what that permits

This card applies to streamed Claude API responses in which tools are defined with `strict: true`, the setting that makes tool inputs follow your JSON Schema. The ending of the stream decides whether any tool call in it may be executed.

| Ending | Run the calls? |
|---|---|
| `message_stop`, with stop reason `tool_use` | Yes |
| `stop_reason: "schema_enforcement_failed"` | No; discard the response |
| An early stop such as `max_tokens` | No |
| An `error` event | No |
| Any other stop reason | No |

**The first row needs both conditions.** Seeing `message_stop` is half of the check, and the stop reason `tool_use` is the other half. Otherwise the last call might be incomplete.

**Rows two to four are the endings of an unfinished call.** When a strict call breaks off after part of its input was delivered, the stream closes in one of those three ways.

**A closed block earns no exemption.** The `content_block_stop` event marks a `tool_use` block as closed, but a closed block in a stream with a "No" ending still isn't safe to run.

**`schema_enforcement_failed` is rare.** It can follow a strict call that doesn't match its schema or that names a client tool missing from the request. On models later than Claude 5.5, such a mismatch can also just produce fewer calls than expected, with no error. In a request that Inference hooks govern, the response can stop with `schema_enforcement_failed` instead of running server tools or MCP tools.